`output.FileID` connects the two steps for retrieving files that Claude generated through code execution or an Agent Skill. In the Anthropic Go SDK, each `output` is an entry of `b.Content.Content` on a code execution result block. The first step gathers the ids, and the second passes each one to `client.Files.Download`.

```go
// step 1, inside each result block case
for _, output := range b.Content.Content {
    fileIDs = append(fileIDs, output.FileID)
}

// step 2
for _, id := range fileIDs {
    file, err := client.Files.Download(ctx, id, anthropic.FileDownloadParams{})
    if err != nil {
        log.Fatal(err)
    }
    // copy file.Body to disk here
    file.Body.Close()
}
```